An immunologist runs a gene list through Enrichr MCP Server, a Claude marketplace plugin made by Tianqi Tang for gene set enrichment analysis, and wonders why a borderline term she half expected is not among the results. Her first guess is that the library she cares about is not covered.

Coverage is not the limit. According to its listing, Enrichr MCP Server supports all available gene set libraries from Enrichr. The limit lies in what comes back: the server returns only statistically significant results, defined as adjusted p < 0.05, for LLM (large language model) tools to interpret. A term with an adjusted p-value of 0.05 or higher is therefore not returned, whichever library it belongs to. Note that the cutoff applies to the adjusted p-value. If her expected term is in a queried library but missed that threshold, it will not appear.